Desktop control with Claude on Microsoft Foundry hosted on Azure covers eight models in the Messages API. Seven carry available status: Claude Haiku 5.5, Claude Sonnet 5, 5.5, and 5.6, and Claude Opus 4.8, 5, and 5.5. One more, Claude Haiku 4.5, is supported in beta, and no other model has beta status there. The feature behind this screenshot, mouse, and keyboard access is the computer use tool.